Not every cloud account is ready to link the moment you have its ID. Ask whether it's an AWS GovCloud (US) account or the associated standard account, whether it's in use by another Anthropic organization that you have, whether it carries a data retention exemption or zero data retention (ZDR) today, and whether you provide ZDR to end customers. A single yes means the next move is a message to your Anthropic account team, ahead of any linking in the Verification Portal.